**Logging the web requests that sandboxed commands make**

Marta runs platform security at a logistics company. Developers there use Claude Code with its sandbox, and she wants the HTTP requests from sandboxed commands to pass through a filtering and logging proxy that her team already maintains. Claude Code's own domain prompts don't give her the request log she is after.

The Claude Code setting that fits is `sandbox.network.httpProxyPort`. It points the sandbox at your own HTTP proxy in place of the one Claude Code runs. Organizations use it to inspect HTTPS traffic, apply their own filtering rules, or log requests.

```json
{
  "sandbox": {
    "network": {
      "httpProxyPort": 8080
    }
  }
}
```

Marta has to plan for one consequence: her proxy takes over filtering. Claude Code stops applying its domain lists and network prompts to traffic sent there, so the rules she wants enforced must live in her proxy.